`runner.generate_tool_call_response()` lets you inspect tool results in the Claude Python SDK's beta tool runner before they are sent to Claude. Call it in the loop when the stop reason is `tool_use`. It returns a dict shaped `{"role": "user", "content": [...]}`. For any block with `is_error` set, raise an exception to stop the loop, or log it and continue so Claude handles the error.

```python
for message in runner:
    tool_response = None
    if message.stop_reason == "tool_use":
        tool_response = runner.generate_tool_call_response()
    if tool_response is not None:
        for block in tool_response["content"]:
            if block.get("is_error"):
                raise RuntimeError(f"Tool failed: {json.dumps(block['content'])}")
```